**Which workshop tool fits calendars, monitoring or Slack**

An agent that needs live monitoring data from Datadog, Grafana or CloudWatch gets it by rewriting the `query_metrics` tool. Schedules from the Google Calendar API or Microsoft Graph go behind `get_calendar`. For the Slack Web API, the matching tool is `send_slack_message`, provided you have added it on your own. These pairings are suggested first swaps when replacing JSON-backed Python mocks with real APIs in the Claude Agent SDK workshop (`anthropics/agent-sdk-workshop`).